Gareth, who coaches a youth rowing club, let Claude sign in to the regatta registration site without checking with him during the busy season. The season is over, and he wants to approve each sign-in again.

He can change the mode in Claude's saved logins (beta, rolling out gradually on Pro, Max, and Ultra plans in the US). Under Settings > Capabilities > Saved logins, he selects the login and switches it from "Always allow" to "Ask every time." Switching in either direction needs his passkey, which he confirms with a face, fingerprint, screen lock, or phone, and he may have to enter the password again.

Going back to "Ask every time" includes a step that locks the login with his passkey, and Gareth must finish it. Until he does, Anthropic still holds the key to decrypt the password.